The Claude Admin API has no on/off switch for the IP allowlist. Its beta allowlist endpoints read the list, replace it, and report whether the allowlist is currently enabled, but they can't change that state in either direction. Enabling or disabling falls to someone who manages the allowlist, such as an admin or owner, working in the settings page of the Claude Console or claude.ai.